An engineer maintains an internal assistant for warehouse staff, built on the Messages API with tools for checking stock and tracing shipments. After a worker submits a question, the screen shows only a spinner until the full answer arrives. Some workers assume that the app has frozen and submit the question again.

Streaming fits this symptom. With streaming, the app receives Claude's response as it is produced instead of all at once at the end. In an agent that uses tools, this lets users see which tool Claude chose while they wait. The engineer can stream the response and show the chosen tool on screen, so a worker who asked about a missing pallet sees that Claude picked the shipment tracing tool before the final answer appears.